**Three version steps of Claude's text editor tool, compared**

Four versions of the text editor tool, the Anthropic-defined tool with which Claude views and edits files, appear in its change log. Four versions mean three steps, and each step was of a different kind.

**Step one: `text_editor_20241022` to `text_editor_20250124`.** Capabilities did not change at all. The earlier version launched on October 22, 2024 alongside Claude Sonnet 3.5 (since retired). The later one was optimized for Claude Sonnet 3.7 and was entered in the log on March 13, 2025, when standalone documentation for the tool was introduced. The log date here differs from the digits in the version string, unlike the other three entries.

**Step two: `text_editor_20250124` to `text_editor_20250429`.** This release of April 29, 2025 was made for Claude 4 and was the largest step. It removed the `undo_edit` command, and it updated the tool's name to reflect an architecture based on `str_replace`, the command that swaps an exactly matching string for new text.

**Step three: `text_editor_20250429` to `text_editor_20250728`.** On July 28, 2025 an updated tool fixed some issues and gained the optional `max_characters` parameter, which controls truncation when viewing large files. Nothing else distinguished it from the April version.

The result of steps two and three is visible in a current tool definition for the Messages API's `tools` list:

```json
{
  "type": "text_editor_20250728",
  "name": "str_replace_based_edit_tool",
  "max_characters": 10000
}
```

The `max_characters` line may be left out, and it is compatible only with `text_editor_20250728` and later versions.